**I've worked with Twilio for years, mostly in Flex and TaskRouter rather than plain messaging. My understanding is that the Twilio plugin for Claude reaches those products as well. Correct?**

That's correct. The Twilio plugin's listing on the Claude marketplace names five further areas that it covers: Lookup, phone numbers, Flex, TaskRouter and Studio. These come in addition to the topics the listing mentions first, which include sending SMS, WhatsApp, RCS or Twilio Email, handling calls, building voice AI agents and verifying users with one-time passwords (OTP). You use the plugin inside Claude and Claude Code, where it draws on Twilio's docs and API specs. It only reads documentation.